**Question:** My embedding tool search, built from the Claude Cookbook, returned a barely related tool. Doesn't it drop anything below some score?

**Answer:** No, it has no similarity cutoff. The Python recipe "Tool search with embeddings" (November 24, 2025) sorts tools by cosine similarity and returns the top `top_k`, however low the last score is:

```python
top_indices = np.argsort(similarities)[-top_k:][::-1]
```

Weak matches can therefore appear. In the recipe's own test, with SentenceTransformer's `all-MiniLM-L6-v2` embeddings over eight tools, the query "stock market data" with `top_k=3` returned:

```
1. get_stock_price (similarity: 0.524)
2. get_market_news (similarity: 0.469)
3. calculate_compound_interest (similarity: 0.244)
```

The third tool scored far below the first two. It was included because three results were requested and it had the next highest score.